**"19.8 s/turn, $0.031/call, 480 output tokens"**

A line like this tells the owner of a Claude-powered app how long a turn took, what a call cost and how much text came out, in plain absolute units, which is how an eval should state them first. The numbers are collected for each case whether a programmatic check, a model judge or a person grades quality. Each gets its own column next to the quality score, unblended. They are the eval's side-channel metrics.